Registering the Amazon S3 bucket took a meal-kit company's developer one `ant` command with no header flags. She assumes that linking the bucket to a workspace needs no flags either.

The two kinds of request differ. She is setting up customer-owned storage, the Enterprise Frontier Safeguards beta feature that keeps a workspace's Sealed Safety Data in your own bucket. The `ant` CLI and the Anthropic SDKs always add the credential and the `anthropic-version` header. They add `anthropic-beta: efs-2026-10-01` on External Storage requests too, where an External Storage is Anthropic's record of the bucket.

Workspace requests that set `inference_data_privacy`, such as attaching or detaching the storage, don't get the beta header automatically. In the CLI, she adds this to those commands:

```bash
--beta efs-2026-10-01
```

In an SDK, the caller passes `efs-2026-10-01` to the SDK on the same requests.